**Can my MCP server tell whether Claude Code has tool search turned on?**

*I maintain an MCP server and would like to know, at `tools/list` time, how Claude Code is going to load my tools.*

Yes, from Claude Code v2.1.333 onward. When the environment variable `CLAUDE_CODE_MCP_TOOL_DISCOVERY` is `1`, Claude Code tells most MCP servers when tool search or Code Mode is on. The signal travels in the `_meta` of `tools/list` requests, as the keys `com.anthropic/tool-search` and `com.anthropic/code-mode`.

```bash
export CLAUDE_CODE_MCP_TOOL_DISCOVERY=1
claude
```

Claude Code can send these keys by default, so a user who doesn't want them sent sets the variable to `0`, which omits them. The variable is ignored in project and local settings, so putting it in either of those does nothing. Exporting it in the shell before launch, as above, works.